Negative numbers or non-integer values in a CITE-seq protein matrix, along with poor training results, point to protein data that has already been normalized. The troubleshooting guide of the scvi-tools skill in Anthropic's bio-research plugin traces this to Seurat, whose `NormalizeData(normalization.method = "CLR")` transforms the raw ADT (protein) counts. Such CLR-normalized input is unsuitable for totalVI, which needs protein data as raw integer counts.